# Decision guide: limiting what Claude Code reads and writes outside the project

**You want Claude's editing tools kept inside the working directories.** Set `permissions.blockWritesOutsideWorkingDirectories` to `true` (v2.1.314 or later). `Write`, `Edit`, and `NotebookEdit` then reject outside paths in all permission modes, `bypassPermissions` included. Claude Code's own work continues, because files such as plan files, the scratchpad, a background session's `tmp` directory, and `.md` files in the project's auto memory remain writable.

**You want to limit where shell commands write.** The write block is the wrong tool, as it leaves shell commands, MCP tools, and programs launched by hooks alone. Turn on sandboxing for shell commands.

**You want sandboxed commands kept from reading user files.** Combine sandboxing with `permissions.blockReadsOutsideWorkingDirectories` (v2.1.257 or later). Sandboxed commands are then denied your home directory plus `/Users`, `/home`, `/root`, `/Volumes`, `/mnt`, `/media`, `/run/media`, and `/srv`, with the working directories and a few needed locations re-opened. Don't count on this if `sandbox.filesystem.disabled` has turned filesystem isolation off, if `allowManagedReadPathsOnly` is set, or if your starting directory's path includes a glob character like `*`, `?`, or `[`. Only the file tools enforce the block in those situations.

**You want the file tools to reach one outside file or folder under the read block, without making it a working directory.** List it in `permissions.blockReadsExemptPaths` (v2.1.315 or later), passed for example through the `--settings` flag. Reads of the listed path fall back to your permission rules and mode, while sandboxed commands gain nothing from it.

**You want Claude to edit a Claude Code settings file while the write block is on.** No added directory allows that. A settings file can lift the block, so such writes are refused even inside the working directories, and you make the edit yourself.